A platform lead at a logistics company has started letting coding agents work on engineers' laptops and wonders whether they belong somewhere more controlled. Jason Clinton, Anthropic's Deputy CISO, addressed this in his July 21, 2026 article "How Anthropic secures its AI-native software development lifecycle." He wrote that remote coding was previously used mainly to contain intellectual property, and that more mature AI coding teams were adopting these environments to contain agents. Anthropic moved its developers to remote virtual machines, where agent traffic is egress-allowlisted.

Clinton's enduring principle for the Code stage has two parts. Shifting security left means closing the loop between discovering a vulnerability and updating the instructions that shape how Claude generates code. Teams should also limit the blast radius, under the Principle of Least Agency, and limit what an agent can access, with hard boundaries as appropriate.